**breakdown-to-next-report without the current PM plan**

The breakdown-to-next-report skill in the Claude for Manufacturing plugin normally drafts an adjustment to the PM (preventive maintenance) plan for the planner. When the current PM plan is not available, that step degrades to a recommendation that first asks what today's interval is. It is not removed from the chain: the skill's degradation table states in bold, "The step stays either way."